**Restarts and dead endpoints when an MCP webhook never expires**

Restart recovery for ordinary MCP webhook subscriptions relies on clients resubscribing in their refresh cycle, and cleanup of orphans relies on expiry. Neither mechanism works when the client may never refresh or unsubscribe again. SEP-3415, the MCP Events Extension proposal created 2026-10-05, covers the gap with two rules. Surviving restarts is mandatory: the server MUST persist these subscriptions. Removing one is permitted after deliveries keep failing for a server-defined window, and a `terminated` envelope SHOULD then be attempted. Both rules apply to subscriptions granted `refreshBefore: null`.